A family-history app's roadmap holds three separate items for its biography-writing agent: a live progress view, a box for adding hints mid-run, and a stop button. The developer has budgeted a different mechanism for each.

In Claude Managed Agents (beta, header `managed-agents-2026-04-01`), the session event stream covers all three. It handles sending events, streaming responses, and interrupting or redirecting a session while it runs. For a session working toward an outcome, meaning a target result graded against a rubric, the mapping is:

- Progress view: `agent.*` events, such as messages and tool use.
- Hint box: a `user.message` event, which directs the work and is optional.
- Stop button: a `user.interrupt` event, which pauses work on the current outcome and marks the `result` of `span.outcome_evaluation_end` as `interrupted`.

After an interrupt, a new outcome can be started.